`PreToolUse` and `PermissionRequest` hooks changed in third-party (3P) deployments with Claude Desktop v4.16336.0 (2026-11-03). On PCs without Git for Windows, such a hook blocks calls when its command is only a quoted path or string and it has no `shell`, `args` or `"onFailure": "continue"`. One fix is to install Git and reopen Claude. When the command is an `.exe`, unquote it and add these keys to the hook:

```json
"args": [],
"onFailure": "block"
```